**Q: Three platforms offer the advisor, so they all expose it through the same APIs, right?**

They don't. The advisor lets a faster executor model consult a more capable advisor model mid-generation, and it is in beta on all three platforms, but API coverage differs. The Claude API and Claude Platform on AWS each list it for both the Messages API and Managed Agents. Claude Models on Google Cloud (Anthropic managed) lists it for the Messages API only.

On the Google Cloud platform, that means adding a tool of type `advisor_20260301` to the request's `tools` and sending the beta header `advisor-tool-2026-03-01`. The Managed Agents form, which sets `advisor` in the agent's `multiagent` block, is listed only for the other two platforms.